The renewal-tracker skill in Anthropic's claude-for-legal commercial-legal plugin does more than list dates: its output includes recommended actions. One kind names whom to ping, which is the business owner recorded in each entry of the renewal register. The other kind points out which contracts have uncapped pricing on renewal, so that the team can get leverage before the notice window closes.